The director of a small nonprofit wants the decisions from her quarterly planning call written into a document. She remembers the topic of the call and little else.

A four-step pattern named "Search Then Create a Zoom Doc" handles this. It comes from the zoom-mcp skill of the partner-built Zoom plugin in Anthropic's knowledge-work-plugins repository:

```text
Step 1:
search_meetings
  q: "Q1 planning"

Step 2:
get_meeting_assets
  meetingId: "MEETING_ID_OR_UUID"

Step 3:
switch to the dedicated zoom-docs-mcp server

Step 4:
create_file_with_content
  file_name: "Q1 Planning Summary"
  content: "# Decisions\n\n- ..."
```

The tool `search_meetings` finds the call, and `get_meeting_assets`, given the meeting ID or UUID, retrieves meeting-related assets such as summaries. The third step is a change of server: the work moves to the dedicated zoom-docs-mcp server before the document is made. There `create_file_with_content` takes a `file_name` for the doc and the `content` to put in it.